Mei maintains the interface code for a telescope retailer's web shop. Marketing wants Claude's decks to match the site, and someone suggested she copy every color and spacing value into a spreadsheet.

Since those values already exist in code, the better fit is Sync from GitHub, one of the cards on a new design system page in Claude. A design system is the brand record that Claude reuses. Claude asks Mei which repository to read and what she wants brought in. It then reads the code and imports colors, type styles, spacing, corner radii, fonts, logos and docs. Claude is designed to leave the repository unchanged. Mei tells it which folder holds the interface code, which gives it less to read than the whole repository. Design systems are in beta on Pro, Max, Ultra, Team and Enterprise plans and aren't available on Free.